**Q: Which of the Moda plugin's tools deal with brands? I'm guessing there's more than one.**

Your guess is correct. The tool list on Moda's Claude marketplace page includes four tools whose names begin with `brand_`:

- `brand_create`
- `brand_list`
- `brand_show`
- `brand_update`

The verbs in those names are create, list, show, and update. No `brand_delete` appears in the list, although the plugin does have `canvas_delete` and `drive_delete`. Brands matter to how the Moda plugin for Claude is used, since its listing tells users to connect Moda, add their brand, and then create, and it describes the results as on-brand work. The listing gives the four tools by name only.